**Where older and unassigned usage ends up**

Most usage that predates your organization's access to reporting by project isn't listed under a project. Neither is usage from products that don't record a project, or usage outside a project, tagged chat or session included. Some usage also misses a project because none was assigned at the time, even though its session has one. In a Usage and Cost Analytics API report grouped by project and project tag (beta, header `analytics-usage-cost-2026-08-24`), this usage sits in rows with no project ID.